`/ip-legal:matter-workspace close <slug>` archives a matter in the ip-legal plugin of Anthropic's claude-for-legal repository, and it never deletes one. The matter-workspace skill has Claude log the close date in the matter's `history.md` and move the folder identified by the slug:

```
matters/<slug>/ → matters/_archived/<slug>/
```

After the move, the closed matter is no longer active, but it remains readable for retention and conflicts purposes.